A professional Word document, not markdown text, is the required deliverable for an equity research initiation report in Anthropic's anthropics/financial-services repository. Claude is told to use the DOCX skill to create a `.docx` file that has proper styles, headers/footers and formatting. "NO MARKDOWN" appears among the critical requirements. These instructions come from `assets/report-template.md`, the Equity Research Initiation Report Template in the equity-research plugin's initiating-coverage skill.